**Briefing: Unthread in the Claude marketplace**

Unthread is a support-ticket plugin that appears in the plugins section of the Claude marketplace, at claude.com/marketplace/plugins/unthread. Its tagline is "Manage and automate your support tickets", and the listing has an "Add to Claude" button for adding it to Claude.

*What the listing says it does.* Three activities are named, all carried out directly from Claude. The first is searching conversations. The second is monitoring SLAs, or service level agreements, which are the commitments a support team makes about the service it gives. The third is analyzing support metrics, the measurements that show how a support operation is doing.

*How the listing positions it.* The phrase the listing uses for Unthread is "a support intelligence layer". It invites users to make Unthread "a native part of your AI workflow" and says the result helps them stay on top of their helpdesk's performance. A helpdesk, in this context, is the team and system that receive and answer support requests. These descriptions are the listing's own claims about the product.

*How the claims relate.* Tickets are the subject of the tagline. The three named activities concern looking into support work: finding conversations, watching SLAs and studying metrics. The stated purpose ties those activities to a goal, which is keeping track of helpdesk performance from inside Claude.